**Compliance API off, condition documented**

"Compliance API off, condition documented" is one of the visibility choices for a Claude Enterprise rollout. It applies when no review process exists and none is planned. The organization leaves the Compliance API, its record of conversation content, off for now and writes down the condition that would turn it on. The cost is a gap: until the Compliance API is on, questions about that period have no content record to draw on.